When CI runners misbehave, one sample playbook starts by asking whether one runner class or all of them are affected, then looks for a stockout at the cloud provider. After that it lines up runner-image updates, pool-size changes and scheduler deploys that fall in the window, and finally it reads the complete log of a single dead job. The sequence is meant to be followed in order, ending once the timeline accounts for the symptom. It comes from the fictional runner-infra triage reference in Anthropic's anthropics/oncall-kit.